Citation granularity in the Claude API has a floor, and chunking sets it. When the citations feature is enabled so that Claude's claims come with supporting passages, the API divides document contents into chunks, and a chunk is the smallest unit Claude can cite. With sentence chunking, the minimum is a single sentence. Longer references remain possible: Claude can chain multiple consecutive sentences together to cite a paragraph or a longer passage.